**`monitor` versus `shell` for a Monitor's script in Claude Code hooks**

A Monitor's script that used to appear as `shell` appears as `monitor` from Claude Code 2.1.329, released November 19, 2026. Hook code that searched for `shell` to find such scripts needs the new value on that version and later. The change affected two hooks, Stop and SubagentStop, and the list in question is `background_tasks`.